Spending figures for Claude Models on Google Cloud (Anthropic managed) can be viewed on the **Cost** page of the Claude Console or fetched through the beta Usage and Cost Analytics API. A developer who already pulls usage there through the legacy API might expect a matching call for cost. That call doesn't exist on this platform, since the Usage and Cost API exposes its usage endpoint there but not its cost endpoint.